**Troubleshooting: plugins disappeared after a marketplace edit in Claude Desktop on 3P**

**Symptom.** An administrator edited an entry in `allowedPluginMarketplaces`, the managed-configuration key that lists plugin marketplaces, and plugins that users had installed from that marketplace are gone.

**Cause.** Claude Desktop on 3P treats a change to an entry's `url`, `repo` or `path` as removing the marketplace, and removal uninstalls the plugins users installed from it. Reorganizing a repository can trigger this, because `path` is the optional field on `github` and `git` entries that points to the marketplace's folder when it isn't at the root. Editing `ref` does not count as removal. That optional field holds a commit SHA, branch or tag, follows the default branch when empty, and must be a full SHA for some automatic installs.

**Prevention.** Use `expectedName` when you move a marketplace. In the same change that removes the old entry, set the new entry's `expectedName` to the old marketplace's manifest name. Match the letter case and leave the field set afterwards. Plugins that the new marketplace holds under the same names then normally stay installed, with some exceptions.

If the old manifest name is `Team-Tools`, the replacement entry looks like this:

```json
{
  "source": "github",
  "repo": "example-org/new-plugins",
  "path": "marketplace",
  "expectedName": "Team-Tools"
}
```

**Related symptom: the marketplace is rejected.** `expectedName` is also a check. The app rejects a marketplace whose manifest name differs from the configured value, so compare the field with the name in the new source's manifest.